Twenty items per page is the default when listing Claude Tag Slack channels through the Claude API's beta endpoint `GET /v1/organizations/claude_tag/slack_channels`. A caller can shrink a page to as few as 1 item or raise it to the maximum of 100. The setting has no effect on a single-channel lookup made with `slack_channel_id`. The query parameter that controls this number is `limit`.